**Q: Reviewing a teammate's config for our Sign in with Claude app. The token match rule looks loose, but the issuer is ours, so is that harmless?**

It's a real risk. When a confidential client uses signed JWTs for signing in with Claude (beta), `auth.claude.com` accepts any token from your identity provider that matches the rule. A loose rule therefore lets matching tokens issued to something other than your back end authenticate as your app.

The rule is set on the app's **Client authentication** tab in the Claude Console, in one of two ways: a **Subject pattern**, which tokens must match in their `sub` claim, or claim conditions under **Advanced match options**. Whichever your teammate used, tighten it until it is as narrow as your back end allows.